Priya handles purchasing for a marketing agency whose staff work in GoHighLevel. A colleague has asked to use a Claude add-on for tracking deals, and Priya needs to know whether other add-ons from the same maker would each need a separate plan later.

The listing for Sales Pipeline for GoHighLevel, a MakeBox plugin in the Claude plugin marketplace, answers this directly: "One MakeBox plan covers all the tools and all MakeBox plugins for GoHighLevel." By the listing's account, a single MakeBox plan takes in the full tool set, which the listing puts at more than 700 actions, along with every MakeBox plugin made for GoHighLevel. Priya can note that the statement is limited to GoHighLevel plugins from MakeBox, and that it is the listing's own claim.